PandaDoc's plugin for Claude has two main parts, as its Claude marketplace listing describes it. The first is the official PandaDoc MCP (Model Context Protocol) server. The second is a set of ready-made skills, which the listing says cover six areas: NDAs (non-disclosure agreements), quotes, approvals, follow-ups, renewals and contract registers. The listing is at claude.com/marketplace/plugins/pandadoc.